**`dotnet new console -n QuickstartClient` and the four client packages**

`dotnet new console -n QuickstartClient` creates the .NET console project for the C# example client for the Model Context Protocol (MCP), which requires .NET 10.0 or higher. After `cd QuickstartClient`, four `dotnet add package` commands bring in its dependencies: `ModelContextProtocol`, `Anthropic`, `Microsoft.Extensions.Hosting` and `Microsoft.Extensions.AI`.

```bash
dotnet new console -n QuickstartClient
cd QuickstartClient
dotnet add package ModelContextProtocol
dotnet add package Anthropic
dotnet add package Microsoft.Extensions.Hosting
dotnet add package Microsoft.Extensions.AI
```